**Steering synthetic test cases by editing the plan**

Suppose the generated policy documents should be longer, or the customer's question less formal. In the Claude Cookbook's Python notebook for synthetic test data, you get such changes by rewriting the plan Claude produced on an earlier run, its description of what each template variable should contain. Hand the revised text back, and it is added to the end of the generation prompt with a direction to use it in place of a fresh plan. The notebook's `get_test_data` helper does this, with the edited string supplied as `planning_text`.

```python
result = get_test_data(prompt_template, USER_EXAMPLES, planning_text)
```